Section 9.3, Populations for Analyses, is a part of the protocol that Claude writes in Step 4 of the clinical-trial-protocol skill in Anthropic's anthropics/healthcare repository. The reference file `04-protocol-operations.md` sets its length at about 50 lines. It defines the Intent-to-Treat (ITT), Per-Protocol (PP) and Safety populations, and adds the modified Intent-to-Treat (mITT) and Evaluable populations if they apply. It closes by assigning ITT (or mITT if specified) to primary efficacy analyses, the Safety population to safety analyses, and PP to supportive efficacy analyses.